Scenarios B and B2 of the `k12-lesson-differentiation` skill, from Anthropic's k12-teacher-skills repository, handle a math lesson that a teacher uploads (B) or links by URL (B2). Claude is instructed to read the file or fetched content first, then confirm five things: grade level, subject, standard, learning objective and lesson structure. An upload that is unreadable on the first attempt calls for a clear error and a request to re-share. A fetch that fails or returns unusable content calls for a clear error and a request to paste the text or upload the file.